**Three programs, one tool set: which Go runner method fits each?**

*I have a script that prints one answer, a job that processes every message, and a chat UI that should stream.*

The beta tool runner in Anthropic's Go SDK, which automates Claude's tool use loop, has a method for each:

- The script calls `RunToCompletion()`, meant for simple one-shot usage.
- The job uses `All()`, an iterator over each message in the conversation. `NextMessage()` advances one step at a time if you want to drive it yourself.
- The chat UI needs the streaming variant: construct it with `NewToolRunnerStreaming()` and read it with `AllStreaming()`.

The script and the job both build their runner with `client.Beta.Messages.NewToolRunner`.